The private finance channel at Lucía's company has grown. She is the controller, and over a year she has added a project manager, two interns and an assistant "just to keep them in the loop." Now the billing system is being connected so Claude can use it there.

Those casual additions matter with Claude Tag. For a tool connected to a private channel, Claude works through an account created for it, and whatever that account can read is available to every channel member through Claude. The member list is therefore the access list, and it should be kept tight. An intern in the channel could ask Claude for anything the account can read. Lucía removes people who should not see billing data, and the account itself is held to the least access the work needs.